**Q: I wrote a local config for Claude Desktop on third-party (3P), and it asks me to sign in to claude.ai. Wouldn't a typo in the provider setting give me an error message instead?**

Not in this case. Claude Desktop on 3P shows the standard claude.ai sign-in screen when `inferenceProvider` is missing or its name is misspelled. The same screen appears when the key's value in the local configuration file, or in Windows policy under `HKCU`, isn't one the app recognizes. Check both the key name and the value.

The location matters for a bad value. An unrecognized `inferenceProvider` value produces a configuration error when it comes from a macOS configuration profile, Windows policy under `HKLM`, or the root-owned policy file on Linux.